Priya, who manages laptops for a design agency, edited the managed settings so that staff plugins could overrule denied commands in Claude Code. Nothing changed. Looking again, she found she had typed the value in quotation marks.

The option she set, `allowModsToOverrideDenyRules`, belongs to `sec-default`, the built-in mod that keeps an organization's policy out of reach of personally installed plugins. It is off unless its value is the literal `true`, so the string `"true"` leaves it off. When the option reads as unset, deny rules and asks keep holding over a person's plugins, with one exception called the plain prompt. The working entry looks like this:

```json
{
  "pluginConfigs": {
    "cc-plugin-sec-default@builtin": {
      "options": { "allowModsToOverrideDenyRules": true }
    }
  }
}
```

`allowModsToWriteUserSettings` is read the same way and also needs the literal `true`. The locking option `allowManagedModsOnly` works in the opposite direction: it is on unless absent or `false`, so a mistyped `"true"` still locks.